**Q: My understanding is that the Common Room plugin's compose-outreach skill doesn't always run a web search before drafting. Is that right?**

A: Yes. When Common Room returns strong signals on the target, the skill tells Claude to use them and skip web search. Claude searches only when those signals are thin or when you ask for external hooks (public reasons to reach out). The skill gives two queries:

```
"[company name]" funding OR acquisition OR launch OR announcement
"[contact full name]" "[company name]"
```

The first covers the last 30 days. The second looks for recent articles, interviews, posts or talks. Among the results, Claude is to prefer hooks that are under two weeks old, public, and a sign of change, such as growth, a new role, a new product or a new market.